Git operations in a sandboxed Claude Desktop Code session can fail because the command can't see what it depends on: `~/.ssh`, a signing key, stored git credentials, an included git configuration file, or the file that a symlinked git configuration points to. All of these live under the home folder outside the session's folder and allowed roots, and the failure lasts until the user re-opens those paths through their own Claude Code settings. The setting that hides them is `blockReadsOutsideWorkingDirectories`, available from Claude Desktop 1.46388.1 and effective in sessions running Claude Code v2.1.257 or later.